**Q: I'm signing in to an MCP server from `/mcp` in Claude Code and it's going badly. First no browser popped up, and on another try I logged in but landed on a connection error page. Do I start over?**

Both problems have a manual workaround within the same OAuth sign-in to the Model Context Protocol (MCP) server.

If your browser doesn't open automatically, copy the URL that Claude Code provides and open it yourself.

If you authenticate and the browser redirect then fails with a connection error, go to the browser's address bar and copy the full callback URL, which is the address the browser was redirected to. Paste that whole URL into the URL prompt that appears in Claude Code.